**Q: In the Claude Code Migration Kit's stress test, the pilot produced correct translations, but the implementer skipped some rulebook rules to get there. Does that pass?**

It fails. Alongside the bakeoff of two translators, `prompts/03-stress-test.md` sends the same files through a pilot run, which is the production pipeline exactly as the translation fan-out will use it: one implementer, two adversarial reviewers and one fixer, with the same prompts. The reviewers carry one extra standing question, whether the implementer followed the rulebook, and they cite the section for every deviation. A translation that comes out right because the implementer ignored the rules counts as a failed pilot. In the prompt's words, "the fan-out depends on obedience, not on three files going well."